**When to treat a Claude Desktop SSH host as compromised**

A host on which a non-root account owned `/` or `/etc`, or was able to write to either, should be treated as compromised, and the settings-file repair goes no further. If no such account had that access, the administrator corrects the owner and mode on that single folder, never adds `-R`, and doesn't alter the other folders listed in the details. This check applies when Claude Code won't start and Claude Desktop's error details for `/etc/claude-desktop-ssh/settings.json` mention the owner or mode of `/` or `/etc`.